At closing time, a museum's collections tool sweeps up every agent session that looks quiet. One evening a sweep call is rejected with a 400; another evening the call goes through and a long cataloging job is cut short. Both sessions were reported as `idle`.

These Claude Managed Agents sessions had workflow runs still open, and in that case the session's status is not enough to judge whether cleanup is safe. An archive or a delete might return a 400 even when the session is `idle`, and an archive that succeeds ends the run.

The sweep needs an extra step before `sessions.archive()` or `sessions.delete()`: ask the agent to stop its runs, or wait until each run has ended. Polling `sessions.retrieve()` until the status leaves `running` addresses a different problem, the short lag after an idle event, and doesn't replace this step.